**I assumed a beta like Claude's progress updates couldn't qualify for zero data retention. Does it?**

It does qualify, with one caveat. Progress updates, the short notes Claude writes between tool calls, are eligible for zero data retention (ZDR) even though the feature is in beta. The eligibility applies to the `/v1/messages` endpoint when used with `thinking`, which is where you set `thinking.display` to `"updates"` and send the `thinking-display-updates-2026-08-18` beta.

The caveat is that restrictions apply to Covered Models. Check whether the model you plan to call is a Covered Model, and what those restrictions are, before counting on ZDR for that request.